Designer Yuto is sketching screens for an email assistant based on the email agent demo in the anthropics/claude-agent-sdk-demos repository. A short delivery summary belongs in the flow of the conversation, a task board deserves its own area, and a meeting detail view should pop up over everything else. He asks the developers whether every custom view has to look like a chat message.

It does not have to. In the demo's UI State and Components Specification, custom components can be displayed in three ways: inline, as a panel, or as a modal. Components are React components that render UI state, the persistent data that actions and listeners update. Yuto can plan the summary inline, the board as a panel and the detail view as a modal. Since one state can power several components, two of his views could also show the same data.